Release 3.0.0 is the minimum at which the steps for fixing a wrong MCP tunnel domain or ID in Claude Enterprise work for one category of tunnel, the research preview tunnel. Three signs on the tunnel's page in claude.ai mark that category, and any one is enough: a **Beta** badge, a **Beta token**, or a missing **Connect tokens** section. Below 3.0.0, the two options are upgrading from research preview and asking the Anthropic account team.